An endpoint, parameter, or behavior that a Linked billing integration relies on today can be different later in the beta. The reason is that Linked billing is part of Claude Platform OAuth, which is prerelease software that might not be suitable for production use. Two sets of terms govern it: the developer's own agreement with Anthropic (the Commercial Terms of Service is one example) and the Service Specific Terms. Anthropic's label for software offered this way is a Beta Service.